Advisor and orchestrator are the names of the only two measured shapes in which a pair of Claude models can beat one model. In the advisor shape, a cheaper executor runs the loop and consults a frontier model on hard decisions. In the orchestrator shape, a frontier model plans and delegates bulk work to cheaper workers. Each is an architecture change and has to be validated as one, and a design that routes one conversation between models also inherits the costs of switching models.